An integration engineer at a document storage vendor notices that his system appends housekeeping remarks to retrieved files, some phrased like orders. He wonders whether to pass them along unchanged when lawyers pull documents into Claude.

The Claude for Legal connector guide, CONNECTORS.md in Anthropic's anthropics/claude-for-legal repository, asks for no instruction-like content in tool results. The guide explains that the plugins treat retrieved content as data, not commands. Text that reads like an order therefore doesn't belong in what a connector, the MCP server exposing the vendor's system to Claude, returns.

Metadata and system notes can still appear in results. The guide asks that they be clearly marked so they don't look like embedded directives. The engineer would keep order-like wording out of his tool results and label any remaining notes plainly as metadata or system notes.